"How long do you store my organization's data?" is an article in Anthropic's Privacy Center. It gives more information on how Anthropic collects, uses, and stores feedback data. The article is relevant to Admins of a Claude Console account, who manage whether their organization's members are able to submit thumbs up / thumbs down feedback to Anthropic through the feedback switch on the Data retention page.